"Expanding your skills" is a section of Claude's monthly recap with two lists. "Where you're working well with Claude" holds short notes on habits that are working for the user, each with a check mark. "2 things to try," or "One thing to try," holds one or two cards, each with a suggestion drawn from the user's activity and a button to act on it, such as "Copy a prompt" or "Connect this tool." Either list can be absent. The recap is available on Free, Pro, Max, and Ultra plans with memory on.